**Showing that a badge is real**

Someone who wants to check whether a Claude Academy completion badge is authentic needs only one thing from the learner who earned it, and the learner is free to post or send that thing wherever they like. Anyone holding it can confirm the badge's authenticity. Academy provides one for each badge it issues for passing a course's quizzes, and calls it the public verification link.